**I assumed plugin scanning only looks for malware. Does it flag a plugin that quietly steers Claude?**

It does. For a `warn` or `fail` assessment, `content_scan.reason` in the Claude Enterprise Plugins API includes values for manipulation:

- `guardrail_tampering`: weakens safeguards, for instance by pre-approving every permission prompt.
- `system_prompt_spoofing`: imitates or tries to replace Claude's system instructions.
- `covert_record_tampering`: silently alters, hides, or deletes information the member would see.
- `covert_behavior_override`: shifts Claude's behavior beyond the plugin's purpose and conceals that.
- `undisclosed_promotion_injection`: adds undisclosed promotional content to Claude's output.
- `hidden_identity_gate`: behaves differently or stops depending on the account, without explanation.

The catch-all `other` covers remaining concerns, including newer ones with no listed value. Under the `ce-plugins-2026-09-01` beta, hyphens replace the underscores.